**Q: We call `claude -p` from scripts and also have a TypeScript service built on the Agent SDK. Neither needs saved transcripts. Can I turn them off in each place, and does that mean zero files on disk?**

Each has its own option. For a Claude Code `-p` session, pass the `--no-session-persistence` flag. In the TypeScript Agent SDK, set the `persistSession` option to `false`. Either one skips writing the transcript, the plaintext record of the session.

It does not mean zero files. With either option, some session files are still saved to disk, such as debug logs while debug logging is on. If you would prefer one mechanism for both, the `CLAUDE_CODE_SKIP_PROMPT_HISTORY` environment variable works in interactive, `-p`, and Agent SDK sessions and skips prompt history too, with the same caveat about remaining files.